`COMPOSE_FILE` must list every Compose file when a self-hosted Claude Managed Agents stack uses extra ones. The list includes `docker-compose.yml` itself and any `docker-compose.override.yml`. Export it in the terminal where the rollback's Compose commands will run, for example:

```bash
export COMPOSE_FILE=docker-compose.yml:docker-compose.egress.yml
```

A stack with a custom project name also needs that name exported, as `COMPOSE_PROJECT_NAME`.